# Glossary: terms around the self-hosted Claude Managed Agents console

**Console on your server.** A webpage that a self-hosted Claude Managed Agents server serves at the same address as its API. It is on by default. It lists only what exists on that server, and it is not the Claude Console.

**Claude Console.** The separate product at platform.claude.com. The similar name does not make it the same tool as the console on a self-hosted server.

**Console resources.** The things a person can work with in the browser, with no SDK or CLI. The console creates agents, runs sessions, and manages environments, credential vaults, memory stores, and skills.

**`ant` CLI.** A command-line route to the same work. Code or the `ant` CLI can call the API on the self-hosted server in place of the console.

**`audiences`.** A list in the server's issuer entry for single sign-on. Its order has meaning: the console checks each token against the first entry. The audience of the application registered for the terminal login therefore belongs first, because the console signs people in through that application.

**Worker.** Where a blank agent's built-in tools, such as `bash`, run. A worker polls an environment. A session started in an environment with no worker stops at its first tool call, which waits until a worker runs it.

**Environment.** What a person selects when starting a session. Administrators create environments. People with the `developer` or `user` role see all of them.

**Workers tab.** A tab on an environment in the console, labeled **Workers**, where administrators see that environment's workers. It answers the question to settle before a session starts: does this environment have a worker?